`client.Beta.Organization.Analytics.Usage.List` and `client.Beta.Organization.Analytics.Cost.List` are beta methods in the Anthropic Go SDK (anthropic-sdk-go). `Usage.List` calls GET /v1/organizations/analytics/usage, and its pages contain `anthropic.BetaAnalyticsUsageItem` values. `Cost.List` calls GET /v1/organizations/analytics/cost, and its pages contain `anthropic.BetaAnalyticsCostItem` values. Both wrap their results in `*pagination.ReportPageCursor`.

```go
client.Beta.Organization.Analytics.Usage.List(ctx context.Context, params anthropic.BetaOrganizationAnalyticsUsageListParams) (*pagination.ReportPageCursor[anthropic.BetaAnalyticsUsageItem], error)
client.Beta.Organization.Analytics.Cost.List(ctx context.Context, params anthropic.BetaOrganizationAnalyticsCostListParams) (*pagination.ReportPageCursor[anthropic.BetaAnalyticsCostItem], error)
```